A developer has written a one-sentence summary of what his plugin's helper does, and he wants a way to show concrete moments when it should be called on.

The `ticket-analyzer` agent in Anthropic's create-cowork-plugin skill (knowledge-work-plugins repository) does this by embedding `<example>` blocks inside its `description` field. Each block has four parts: a `Context:` line, a `user:` message, an `assistant:` reply, and a `<commentary>` that explains why the agent fits. The first block reads:

```markdown
<example>
Context: User is preparing for sprint planning
user: "Help me triage these new tickets"
assistant: "I'll use the ticket-analyzer agent to review and categorize the tickets."
<commentary>
Ticket triage requires systematic analysis across multiple dimensions, making the agent appropriate.
</commentary>
</example>
```

A second block covers a user with a large backlog who says "Prioritize my backlog for next sprint". Its commentary calls backlog prioritization "a multi-step autonomous task well-suited for the agent."